**I assumed `--safe-mode` had nothing to do with my status line. Under what conditions does Claude Code ignore mine and use only my company's?**

It does affect it. Claude Code reads `statusLine` and `fileSuggestion` (the custom file suggestion command) only from managed settings, the ones your organization deploys, in three cases:

- `allowManagedHooksOnly` is set.
- `disableAllHooks` ends up `true` from somewhere other than managed settings, once settings precedence has picked the winning value.
- You launched Claude Code with the `--safe-mode` flag.

This narrowing is the second of two checks. The first turns both settings off altogether when managed settings set `disableAllHooks` or the folder isn't trusted under the workspace trust rule for hooks.